Microsoft Entra, when it serves as the Identity Provider for SCIM directory sync with Claude or Claude Console, pushes SCIM changes only every 40 minutes. An administrator who uses Entra may therefore see a delay before provisioning changes appear in the organization. SCIM directory sync provisions and deprovisions users automatically from Identity Provider assignments. It is available for Enterprise plans and for Console organizations that have their own parent organization or are joined to an Enterprise parent organization.